Source attribution in the `deposition-prep` skill, from Anthropic's claude-for-legal litigation-legal plugin, requires a tag on every rule reference, case cite and authority in a deposition outline. Citations from legal research connectors carry `[Westlaw]`, `[CourtListener]`, `[Trellis]`, `[Descrybe]` or the MCP tool name. Web results carry `[web search — verify]`, citations recalled from training data carry `[model knowledge — verify]`, and those supplied by the partner or senior associate carry `[user provided]`. Bates and production-number citations to documents keep their native source. The skill says `verify`-tagged citations have higher fabrication risk and should be checked before the deposition, and tags are never stripped or collapsed.